**`reason` on a `not_applied` fallback credit**

`reason` explains why the beta Claude Messages API did not apply a reprice for a `fallback_credit_token`. It appears in `usage.fallback_credit.status` when `type` is `not_applied`, and it is a closed enum of twelve values: `body_mismatch`, `continuation_excluded`, `continuation_only`, `expired`, `invalid_target_model`, `not_enabled`, `reprice_unavailable`, `temporarily_unavailable`, `variant_fields_present`, `wrong_organization`, `wrong_platform` and `wrong_workspace`. Any additions to this list arrive as deliberate schema updates.